**Is the most capable Claude tier worth a row in a cost search?**

The measurements suggest that it often is not. A tier sitting above the grid's default top row has repeatedly cost more than that row's medium-effort cell, reaching roughly 7× the winning configuration in one measured migration. Running it can still inform you about quality, so it stays outside the grid of model tiers and effort notches as a probe. Workloads differ, and a cost-plausibility screen makes the call for each one. The tier handled this way, when the lineup has one, is the frontier tier.